A chat can show up in a Claude Enterprise Compliance API listing with a blank `name` and messages that have no content. This is how a chat looks after its user deleted it in claude.ai: apart from some documented exceptions, the message content went with it, along with attachments, files generated by tools, and artifacts (structured documents that Claude produced in the chat). The field that marks this state is `deleted_at`, and export code that finds it set should record a deletion instead of an update.